**How to read HTTP headers from a Claude API call in Python**

Sometimes the parsed message is not enough and you need the raw headers or other response metadata. The Anthropic Python SDK provides `.with_raw_response` for this purpose.

1. Insert `with_raw_response` between `client.messages` and `create`. Pass the same arguments you would give a normal call.
2. Read any header from `raw.headers`, for example with `raw.headers.get("request-id")`.
3. Call `raw.parse()` to obtain the `Message`. It is the object that `messages.create()` would have returned, so no second request is needed.

```python
import anthropic

client = anthropic.Anthropic()

raw = client.messages.with_raw_response.create(
    model="claude-opus-5-6",
    max_tokens=1024,
    messages=[{"role": "user", "content": "Hello"}],
)
print(raw.headers.get("request-id"))

message = raw.parse()
print(message.to_dict())
```

Once parsed, the message behaves like any other. Being a Pydantic model, it offers `to_dict()` for a plain dict, as in the last line above, and `to_json()` when you want it serialized as JSON.

If the request ID is the only header you care about, the raw route is optional. The SDK already copies the `request-id` header into `_request_id` on each response object, so `message._request_id` after an ordinary `client.messages.create(...)` gives you the value to log for a failure report to Anthropic. Reserve `.with_raw_response` for the cases where you want other headers or metadata as well.